**Questions and answers: Claude Managed Agents session streaming**

**What happens to a session's transcript when the work is done?**
It stays until you delete it. Sessions in Claude Managed Agents are stateful resources.

**Is zero data retention (ZDR) available?**
Claude Managed Agents is not ZDR-eligible, apart from self-hosted Managed Agents under Legacy ZDR.

**Where can I use the session event stream?**
Four platforms offer it: Amazon Bedrock, the Claude API, Claude Models on Google Cloud (Anthropic managed), and Claude Platform on AWS. It has beta status on all four, and the beta header is `managed-agents-2026-04-01`.

**Which 5-series and preview models does it support?**
It supports `claude-fable-5-2`, `claude-mythos-5-2`, `claude-fable-5-1`, `claude-mythos-5-1`, `claude-fable-5`, `claude-mythos-5`, `claude-mythos-preview`, `claude-opus-5-6`, `claude-opus-5-5`, `claude-opus-5`, `claude-sonnet-5-6`, `claude-sonnet-5-5`, `claude-sonnet-5` and `claude-haiku-5-5`.

**Are any 4-series models supported?**
Six are: `claude-haiku-4-5-20251001`, `claude-opus-4-8`, `claude-opus-4-7`, `claude-opus-4-6`, `claude-sonnet-4-6` and `claude-opus-4-5-20251101`.

**What does the stream report?**
It delivers real-time updates as the agent works. The events you receive are session events, span events and agent events, which describe the session's state and the agent's progress.

**Does a new stream show what the session did earlier?**
No, it delivers only events emitted after it opens. To rejoin a session without a gap, open the stream, list the full event history to build a set of seen event IDs, and then follow the live events while skipping those IDs.